**I'm new to the Claude API and keep hearing about structured outputs. What kinds of jobs are they for? So far I've just been writing "respond in JSON" in my prompts.**

Structured outputs make Claude's responses follow a schema you define. They suit four common jobs: extracting data from text or images, sorting content into categories, generating structured reports, and formatting API responses.

They're also the tool to reach for when prompting falls short. If you have worded your instructions carefully and still receive invalid JSON, missing fields, inconsistent types, or other schema violations, send a schema in `output_config.format` with the request. For example, pulling a name, an email address and a plan of interest out of a sales email is an extraction job that fits well.